**Disposal and null-check gaps in the C# Zoom Video SDK samples**

Two cleanup-related gaps appear in the C# samples reviewed by the Zoom plugin's Windows Video SDK guide, held in Anthropic's knowledge-work-plugins repository. The smaller one, low severity and specific to WinForms, concerns a null check after `Cleanup`; the recommendation is to add this test before events:

```csharp
_sdkManager != null
```

The larger one is medium severity and affects WinForms and WPF alike, with WPF told to apply the WinForms fix. It is the absence of the `IDisposable` pattern in `ZoomSDKInterop.cs`.